**Total cost is flat, but my per-product cost report from the Claude Enterprise Analytics API keeps shrinking. Where's the money going?**

Most likely to a product value that your filter omits. Chat and Cowork unified brings Cowork's features into claude.ai chat, and once a user starts using it, their usage moves out of the chat and Cowork figures and into the unified figures. Days before they started stay under chat or Cowork. Organization-wide numbers, such as total token usage, total cost, and overall active user counts, don't change, which explains the flat total.

Cost and usage reports filtered by product leave unified usage out unless `products[]` includes `chat_cowork_unified`. Repeat the parameter for each value:

```
products[]=chat&products[]=cowork&products[]=chat_cowork_unified
```